Embedded resources are content items with `"type": "resource"` that place a resource inside a tool result. The Model Context Protocol (MCP) specification, version 2026-07-28, says resources MAY be embedded, using a suitable URI scheme, to provide additional context or data. The details sit in a nested `resource` object. A server that uses embedded resources SHOULD implement the `resources` capability.

```json
{
  "type": "resource",
  "resource": {
    "uri": "file:///project/src/main.rs",
    "mimeType": "text/x-rust",
    "text": "fn main() {\n    println!(\"Hello world!\");\n}"
  }
}
```